**When a turn stops at a limit: two `session.error` types in Managed Agents**

In the Claude API's beta Managed Agents sessions, a `session.error` event reports a problem during execution, and its `error.type` names the cause. Two types describe a turn that ended because a limit was reached, with no failed request behind it.

The first is `tool_use_limit_reached_error`, which covers two separate limits on tool use. One limit counts tool-use rounds. A round consists of one model response that calls tools together with the running of those tools. The other limit counts model responses in a row that each request a single tool call and are cut off by the model's output or context limit before the call is complete. None of those incomplete calls runs. Because one error type covers both cases, the `message` field states which limit applied.

The second is `compaction_limit_reached_error`. Compaction is the summarization of the session's context. This error appears when the context has been compacted the maximum number of times in a row and the model produced neither a message nor a tool call.

Both errors have the same consequences. The thread goes idle with `stop_reason: retries_exhausted`, and if it is a child thread it then terminates. The next `user.message` starts a new turn. Two variations exist. In a session with `async_tools` enabled, the thread can stay `running` before it goes idle. And if a tool call still waits on the client, the thread can go idle with `requires_action` instead, without terminating.

These events can be read with `GET /v1/sessions/{session_id}/events`.